**Q: Is there a fast sanity test I can run on my Linux Zoom Meeting SDK build before I sink a whole afternoon into debugging?**

There is: the "Quick Probes" step of the Meeting SDK Linux preflight runbook in the Zoom plugin for Claude, located in Anthropic's knowledge-work-plugins repository. It lists three probes. Verify that initialization and authentication succeed before any attempt to join or start a meeting. Verify that the join/start flow completes once on your target platform without stale state. Then verify that the core media controls, namely audio, video and share, respond to the expected events. In the runbook's order these probes follow the five confirmation checks and precede the fast decision tree.